**Q: What's the Claude Platform feature for talking to Model Context Protocol servers called? And if we'd sooner own the client side ourselves, where do we start?**

The feature is the MCP connector, which connects Claude to Model Context Protocol (MCP) servers. Reach for it when your aim is to link Claude with an MCP server and you have no wish to write a client.

Building your own MCP client is the alternative. The starting point for that is the Model Context Protocol project's guide to building a client, at https://modelcontextprotocol.io/docs/develop/build-client. So a team that wants the connection provided uses the MCP connector, and a team that wants to write the client follows that guide.